**Q: My understanding is that everything in the MCP Transports Working Group goes to group consensus, even closing a proposal. Is that how it works?**

Not everything. In the Model Context Protocol (MCP) Transports Working Group, the WG Leads decide three matters autonomously: meeting logistics and scheduling, prioritization of proposals within the group, and triage and closure of in-scope SEPs (the proposals presented to Core Maintainers). That last power has a condition, since Leads must document their rationale. WG consensus is what settles technical design within the group's scope. Membership takes a third route: approval of a WG Member comes from WG Member sponsors. The current Leads are Kurtis Van Gent and Shaun Smith.